A warehouse system has Claude produce output in a fixed structure and acts on the tool calls in each response to move stock records. The developer plans to salvage any malformed response by patching what looks wrong and running the calls anyway.

The Claude Messages API flags this case, and salvage is the wrong response to it. The `stop_reason` field says why Claude stopped generating, and `schema_enforcement_failed` appears in rare cases when the output doesn't match your schema. The application should discard the response and must not run its tool calls. Placing the check ahead of tool execution enforces that rule, as in this Python function:

```python
def should_discard(response):
    return response.stop_reason == "schema_enforcement_failed"
```

When the function returns `True`, the warehouse system drops the whole response, including any stock updates that its tool calls requested.